**The original model is back, but the prompts remain**

Rafael, a freelance web developer, added an "undo" button that returns his agent to the model it started with. He expected the button to undo everything, yet approval requests keep reaching his users after they press it.

His TypeScript app uses the Claude Agent SDK in auto mode (`auto`), the permission mode where a classifier model allows or blocks actions such as shell commands. On Claude Code v2.1.299 or later, switching to a model that auto mode doesn't support changes the session to `default` mode. Switching back to a supported model does not reverse that. Unless the app asks for auto mode again, the session stays in `default` mode, and calls that need approval and match no allow rule keep reaching the `canUseTool` callback.

Rafael's button should call `setPermissionMode("auto")` after the model is restored. The Python equivalent is `set_permission_mode("auto")`.